`connection_type`, `connection_auth_target` and `user_profile_id` describe the connection in a Claude Platform OAuth (beta) pushed authorization request (PAR). Setting `connection_type` to `organization_shared` means that an administrator approves the connection for a whole organization. With `connection_auth_target` set to `platform`, the connection's requests route to the OAuth app's owner. `user_profile_id` identifies a user profile in the developer's organization that represents the customer and isn't archived.

```json
{
  "connection_type": "organization_shared",
  "connection_auth_target": "platform",
  "user_profile_id": "<user profile ID>"
}
```